**Full signature of the call that pushes a custom frame in the Zoom Video SDK for Windows?**

The method is `sendVideoFrame` on `IZoomVideoSDKVideoSender`. As documented in the Windows Send Raw Video example of the partner-built Zoom plugin (anthropics/knowledge-work-plugins), it returns `ZoomVideoSDKErrors` and takes seven parameters, three `char*` buffers followed by four integers:

```cpp
ZoomVideoSDKErrors sendVideoFrame(
    char* frameBuffer,     // Y plane or full frame
    char* uBuffer,
    char* vBuffer,
    int width,
    int height,
    int frameLength,
    int rotation
);
```

The first buffer, `frameBuffer`, holds either the Y (brightness) plane or the full frame, while `uBuffer` and `vBuffer` hold the U and V color planes. The example compares the returned value with `ZoomVideoSDKErrors_Success` after each frame it sends.